**Seeing why Claude chose a tool**

A developer building a multi-step workflow on the Claude API may want to know why Claude called one tool instead of another, or what it concluded from a tool's output. The way to get that transparency is to turn on extended thinking in the same request that supplies the tools. With Claude Sonnet 5.5, responses can then include thinking blocks that hold the reasoning leading up to the final answer. Ask for `"display": "summarized"` to receive a readable summary, since this model omits the thinking text by default.